Dropping a silent organization from the polling list and deleting its records seems like reasonable cleanup to a developer at a farm equipment dealer. It would leave nothing to restore if the organization answered again.

The daily Security posture check for Claude Platform's Compliance API prescribes a reversible cleanup. It applies when an organization that returned a 200 from the Security posture endpoint then returns a 404 on several runs in a row. Whatever the cause, resolve the organization's unresolved mismatches and its placeholders (the stand-in records for what the Activity Feed store or the endpoint lacks), with no review. Keep calling the organization on later runs. If it returns a 200, reopen them. The silence itself still needs a person once, to ask whether the Security posture page was turned off and, if it was not, to contact the Anthropic representative.